**All my async calls finished, so I withdrew the wait tool mid-conversation. Now I get `must leave the wait tool available after its last message`. Why, if nothing is running?**

The rule depends on what `messages` contain, even after every call has ended. The Claude Messages API requires the wait tool to be available after the last message for as long as `messages` hold a running result or a late result. Old results from finished calls still count.

This 400 error means a mid-conversation tool change took the wait tool away. Either a `tool_removal` block withdrew it, or a `tool_addition` block defined a custom tool named `wait` that replaced it. Since you withdrew it, add it back with a `tool_addition` block that references `wait`.